**Q: Does listing threads in Claude Managed Agents show only the active ones by default? I assumed so and never passed a filter.**

The default is the opposite: with no filter, the list returns the session's threads of every status. To narrow it, add the `statuses[]` parameter to the request. It takes one status each time it appears, so you repeat it for every status you want.

Only running threads:

```
?statuses[]=running
```

Running and idle threads together:

```
?statuses[]=running&statuses[]=idle
```

With the second query, threads in any other status are left out of the response. Removing `statuses[]` entirely brings back the unfiltered list, which also includes the primary thread. Session threads are a beta feature of Managed Agents and use the `managed-agents-2026-04-01` beta header.